**How to get a blog post from the marketing plugin's draft-content skill**

These steps use the draft-content skill from the marketing plugin in Anthropic's anthropics/knowledge-work-plugins repository.

**1. Install the plugin.**

```bash
claude plugin marketplace add anthropics/knowledge-work-plugins
claude plugin install marketing@knowledge-work-plugins
```

**2. Start the skill.** Run `/draft-content` followed by the content type and topic, as its argument hint "<content type and topic>" indicates. A plain request to draft, write or create marketing content also triggers it.

**3. Check the structure.** For a blog post, the skill instructs Claude to deliver 2-3 headline options and an introduction that opens on a hook, which can be a question, a statistic, a bold statement or a story. The body should have 3-5 sections under descriptive subheadings, each with supporting points, examples or data references. The conclusion should carry a clear call to action.

**4. Check the search recommendations.** A blog post is web-facing content, so the skill's SEO (search engine optimization) guidance applies. Expect a suggested primary keyword based on the topic, used in the headline and first paragraph, with related keywords in the subheadings. Claude is also told to recommend keyword placement in the meta description, propose a meta description under 160 characters, suggest internal and external links, and note where image alt text could be added.

**5. Read the notes below the draft.** The skill calls for a brief note on the brand voice and tone applied, the SEO recommendations, and suggested next steps such as "Review with your team" or "Pair with a visual".

**6. Answer the closing question.** Claude is directed to finish by asking, "Would you like me to revise any section, adjust the tone, or create a variation for a different channel?"